`copy.deepcopy(initial_message)` starts the construction of the question request in the Claude Cookbook speculative prompt caching example (May 15, 2025, Python). `initial_message` is the user message whose text block holds the large context and carries `cache_control`. The copy receives the user's question as a second, separate text block appended to `content`, so the question follows the cached block in the message sent to the Claude API.

```python
full_message = copy.deepcopy(initial_message)
full_message["content"].append(
    {"type": "text", "text": f"Answer the user's question: {user_question}"}
)
```